**Per company or per person on a Claude platform**

A platform offering Claude to outside customers may serve businesses, individuals, or both. A business customer is represented by a single opaque ID covering the company, while an individual customer gets an ID of their own. The same rule produces both outcomes: each end customer, whether a company or a person, receives one user profile, whose ID the platform sends on that customer's requests.